**`ant auth print-credentials --access-token` in cURL**

`ant auth print-credentials --access-token` prints the access token from your `ant` CLI sign-in, and a cURL call to the Claude Messages API can send it as a Bearer token. It goes alongside the `content-type` and `anthropic-version` headers. Workloads such as CI jobs take their token from Workload Identity Federation instead, and anyone holding a Developer API key can send the key in place of the token.

```bash
curl https://api.anthropic.com/v1/messages \
  -H "content-type: application/json" \
  -H "Authorization: Bearer $(ant auth print-credentials --access-token)" \
  -H "anthropic-version: 2026-10-21" \
  -d '{"model": "claude-opus-5-6", "max_tokens": 1024, "messages": [{"role": "user", "content": "Hello"}]}'
```